**The `keyFinalized` guard on channel messages**

`keyFinalized` is a flag that an MCP App widget sets once it has its server-minted election key, the value used to pick the newest copy in a Claude conversation. The widget's `BroadcastChannel` handler should return early while the flag is false, which keeps it from replying with an undefined key. The same handler drops empty messages and any message bearing the widget's own `instanceId`. In TypeScript:

```ts
channel.onmessage = (ev) => {
  const msg = ev.data;
  if (!msg || msg.instanceId === instanceId) return;
  if (!keyFinalized) return;
  // reply, record the peer and recompute here
};
```